Two event-ticketing companies have just merged. One calls Claude directly through Anthropic, the other reaches it through AWS, and the combined team wants a seat-map agent whose commands run on their own servers. The lead asks which route supports that, and whether one of them is further along.

Both routes work, and both have the same status. Prebuilt self-hosted workers for Claude Managed Agents are available on two platforms: the Claude API and Claude Platform on AWS. A self-hosted worker is a process on your own host that claims sessions from a queue and runs their tool calls, provided through the `ant` CLI and the Python, TypeScript and Go SDKs.

The feature is in beta on each platform, so choosing one over the other does not get the team out of beta. The required beta header is `managed-agents-2026-04-01`.